**Is it true that Kai's security platform is meant to get more capable as newer AI models come out?**

Yes. Anthropic's customer case study on Kai says the company's architecture is designed so that its capabilities advance as frontier models advance. Kai is a cybersecurity startup with an AI-native platform for autonomous defense, and Claude serves as its analysis layer. In that architecture, a harness of deterministic algorithms ingests, cleanses, deduplicates, validates and chunks raw security data before it reaches the model, and Kai routes the analysis work across Claude Sonnet and Opus models, choosing the one best suited to each task. The stated design intent is that progress in frontier models carries through to what Kai's platform can do.